**Three ways to include a picture in a deployment's opening message**

A picture may exist as encoded bytes, at a web address, or as a file uploaded earlier. The Claude API's beta Managed Agents handles each case in a deployment's `user.message` initial event: `base64` with `data` and a `media_type` (such as "image/jpeg", "image/png", "image/webp" or "image/gif"), `url` with a `url`, or `file` with a `file_id`. The chosen object becomes the `source` of an `image` block in the Create Deployment request, `POST /v1/deployments`.

```json
{
  "type": "image",
  "source": {"type": "file", "file_id": "FILE_ID"}
}
```